**`ANTHROPIC_API_KEY` and the Claude Code login prompt**

`ANTHROPIC_API_KEY` is an environment variable that holds an API key, and it can let Claude Code skip the browser login prompt that normally appears on first launch. Two conditions apply. The variable has to be set, and the user has to approve the key when Claude Code asks whether to use it. Skipping the prompt this way depends on that approval as well as on the variable.